Jonas was recently made a Claude Tag admin at a publishing company and was asked to set one house style for Claude across all of Slack. He needs to know whether that is his job or someone else's.

Who can write custom instructions, the standing guidance Claude reads in every session, depends on the scope, meaning the level where they apply:

- An Owner can write them for any scope.
- A Claude Tag admin can write them for workspace and channel scopes.
- Channel members and channel managers can write them for the channel scope, unless members are restricted.

Guidance on the **Slack** page covers every connected workspace and channel, so it needs an Owner. Jonas can ask one to add the style there, or write it himself on each workspace's page.